Staff prompts and customer prompts can sit under the same safeguards when a company serves Claude to customers and also uses it in-house. The staff side lives in a separate organization, called the internal organization, and the terms that apply to it are the same EFS terms. The company's agreement with Anthropic governs access, such as the Commercial Terms of Service, the Service Specific Terms, and the Internal use only terms. The offering is Enterprise Frontier Safeguards (EFS), currently in beta.